**Q: I administer Claude Code for our engineering org and we don't want developers using auto mode. If I commit a setting to each repo, is that enough?**

A repo-level file accepts the key, but it isn't the strongest place for it. The setting you want is `disableAutoMode`, and Claude Code reads it from any settings file: user (`~/.claude/settings.json`), project (`.claude/settings.json`), local (`.claude/settings.local.json`) or managed. For an organization-wide block, put it in managed settings, the configuration your organization deploys, because users can't override it there.

```json
{
  "disableAutoMode": "disable"
}
```

With that in place, auto mode is gone from the `Shift+Tab` cycle, and sessions that would have started in auto mode begin in `default`.